**What happens to an inline SVG app icon in Claude**

A vector logo embedded as inline SVG in an MCP server's `serverInfo` is stripped out by Claude, so it can't serve as the icon of an MCP App, the interactive interface shown in a conversation. A developer whose logo exists as SVG needs a PNG or JPEG version, encoded in base64. The format requirement for declared icons allows only URIs that start with `data:image/png;base64,` or `data:image/jpeg;base64,`.